**Q: If I've understood the Zoom Phone renames, the caller and callee "call log completed" webhooks each keep their own event and end up with `call_element` names. Is that so?**

Yes. In the webhook migration map of the Zoom plugin's phone skill (the Zoom plugin is a partner-built Claude plugin in anthropics/knowledge-work-plugins), the callee event and the caller event have separate chains, and each passes through a `call_history` name before it reaches its `call_element` name:

```
phone.callee_call_log_completed -> phone.callee_call_history_completed -> phone.callee_call_element_completed
phone.caller_call_log_completed -> phone.caller_call_history_completed -> phone.caller_call_element_completed
```

The `callee_` or `caller_` prefix and the `_completed` suffix stay the same at every step. Only the middle part of the event name changes.